Whether a term is mutual or unilateral is a question Claude checks in both the limitation of liability and the indemnification clauses of a contract. On liability it also examines the cap amount, carveouts and consequential damages, and on indemnification the scope, cap, IP infringement and data breach. Intellectual property ownership gets its own five checks: pre-existing IP, developed IP, work-for-hire, license grants and assignment. These key review points come from the review-contract skill in Anthropic's Legal Productivity Plugin.